A design engineer comparing housing variants needs the weight of each one and a list of the dimensions that drive its shape. She looks for a simple read command in the CAD connection and finds none.

According to the Claude for Manufacturing plugin's CAD adapter reference, the Fusion connector has no read command for parameters, regeneration health or physical properties. Each of these is fetched with a script run as `readOnly: true`. The parametric check reads `userParameters` and what drives each feature. Mass, volume and bounding box come from the body's `physicalProperties`. Since return values are discarded, the script prints what it reads.

The reference says `readOnly: true` is enforced server-side and should be used on every inspection call, such as listing bodies, reading parameters or reading a toolpath.